Answering setup questions from memory, an in-house lawyer types a number that doesn't match the document she pasted minutes earlier. The cold-start-interview skill of the privacy-legal plugin (anthropics/claude-for-legal) is written to catch such slips. When a user states a rule citation, statute number, case name, deadline, threshold, jurisdiction or registration number, and it is something Claude can sanity-check, the skill tells Claude to check it before writing it into the configuration.

If the statement conflicts with Claude's understanding or with something the user pasted, the skill has Claude surface it in this form: "You said the threshold is X; my understanding is Y — can you confirm which goes in the profile? `[premise flagged — verify]`"

The skill's reason is that a wrong fact written into CLAUDE.md, the plugin's configuration file, propagates into every future output.